A nurse in Norwich budgets carefully each month, and her boiler is due for a service. She would like to know the cost before anyone comes round. The Checkatrade plugin for Claude can help here, because it lets Claude surface Checkatrade Express options, which are jobs offered at a fixed price.

These options apply to common, straightforward jobs. The plugin's listing names boiler servicing and repair, gas safety certificates (CP12), central heating maintenance, and basic plumbing or electrical work. Her boiler service is on that list, so she gives Claude her UK postcode and describes the job, and Claude can show fixed-price Checkatrade Express options. A bigger project, such as a loft conversion, is not among the jobs named for fixed pricing; for that, Claude returns ranked local tradespeople to compare and contact.